**I'm new to the Claude API and writing a chat backend in Java. Someone told me the SDK can avoid re-uploading the whole chat each time. What do I call?**

They meant the message thread helper. Message threads are a beta Messages API feature: the server keeps the conversation for a short time, and later requests send just the new messages. In the Java SDK, release 3.2.0 or later, you build a `ThreadCreateParams`, pass it to `thread(...)`, and then call `send` for each turn. With the builder settings and message text elided:

```java
client.beta().messages().thread(ThreadCreateParams.builder()...build())
thread.send("...")
```

As the second line shows, `send` takes a string. The helper holds the conversation only in memory, so keep your own copy if a chat must outlive the Java process.